**How Claude learns what a skill is for, and what the menu calls it**

To choose when a skill applies, Claude in Claude Code needs a statement of the skill's purpose and the situations it suits. That text belongs in the `description` field of the YAML frontmatter at the top of `SKILL.md`. Every frontmatter field is optional, and this is the single one that is recommended. Leave it out, and the first non-empty line of the markdown body stands in for it. The label in the `/` menu defaults to the directory that holds the skill, and the `name` field changes it.

```yaml
---
name: deploy
description: Deploy the application to production
---
```